# Three Analyses on a Trained resolVI Model

resolVI is a semi-supervised scvi-tools method that learns cell type assignments and spatially aware representations directly from spatial transcriptomics data. It is found in `scvi.external`, not `scvi.model`. The spatial transcriptomics reference of the scvi-tools skill, part of the Bio-Research plugin in Anthropic's `anthropics/knowledge-work-plugins` repository, describes several analyses that follow training. In the code below, `model` is the trained resolVI model, `adata` is the spatial dataset, `sc` is scanpy and `sq` is squidpy. The column `resolvi_celltype` holds the labels that resolVI predicted.

## Clustering the latent representation

The latent representation is the learned representation that the model produces for the data. It is saved under the key `X_resolVI` and passed to the neighbor calculation, which is followed by UMAP and by Leiden clustering at resolution 0.5. The clusters are then drawn at their spatial positions.

```python
adata.obsm["X_resolVI"] = model.get_latent_representation(adata)
sc.pp.neighbors(adata, use_rep="X_resolVI")
sc.tl.umap(adata)
sc.tl.leiden(adata, resolution=0.5)
sq.pl.spatial_scatter(adata, color="leiden")
```

## Differential expression

Two cell types can be compared gene by gene on the same model. `T_cell` and `Tumor` are example labels.

```python
de_results = model.differential_expression(
    adata,
    groupby="resolvi_celltype",
    group1="T_cell",
    group2="Tumor"
)
print(de_results.head(20))
```

## Niche abundance

Niche abundance analysis asks how cell type neighborhoods differ. It requires a spatial neighbor graph, so the squidpy graph call has to run first.

```python
sq.gr.spatial_neighbors(adata, coord_type="generic")

niche_results = model.differential_niche_abundance(
    groupby="resolvi_celltype",
    group1="T_cell",
    group2="Tumor",
    neighbor_key="spatial_neighbors"
)
```

The differential expression and niche abundance examples share the same `groupby`, `group1` and `group2` values. Only the niche call takes `neighbor_key`.